**`"path": {"type": "string"}` passes. What's left to check?**

*Our docs bot has a `write_file` tool on the Claude API, written in Python. Inputs are validated against `input_schema`, so a teammate says we can hand `path` straight to the filesystem.*

Your teammate is skipping a step. Schema validation confirms that `path` is a string, and it says nothing about where that string points. A path supplied by Claude is untrusted model output, so confine it to a project root before writing.

```python
from pathlib import Path

ROOT = Path.cwd().resolve()

def confine(path: str) -> Path:
    target = (ROOT / path).resolve()
    if not target.is_relative_to(ROOT):
        raise PermissionError(f"outside project root: {path}")
    return target
```

Keep the schema check as well, especially with `eager_input_streaming` enabled, since the server then no longer validates tool input.